**I'm new to this and a bit nervous. How does the code-modernization plugin verify that my original code won't be edited, and will it change my settings to do so?**

It won't change them. The plugin's commands are written never to edit `legacy/$system`, where your code lives, but that is only a convention until something enforces it. Check 7 of `modernize-preflight` therefore looks for enforcement. The check is read-only, and it instructs Claude never to edit a settings file or suggest loosening a permission.

It reads whichever of these exist: the project's `.claude/settings.json` and `.claude/settings.local.json`, and the user settings, which are `~/.claude/settings.json` or `settings.json` in `CLAUDE_CONFIG_DIR`. Managed (organization) settings are not read, so a rule set there would not show up.